Switching from SigV4 request signing to an API key on Claude Platform on AWS removes none of the IAM requirements. The principal keeps needing the full SigV4 permission set, with `sts:TagGetWebIdentityToken` and `sts:GetWebIdentityToken` among it. Key-based callers require one further grant, which permits the API key method itself: the action `aws-external-anthropic:CallWithBearerToken`.